For analyzing U.S. fixed income trade and reference data with Claude, the Claude marketplace lists a dedicated plugin. It works with two kinds of bond data: records of reported trades, and reference information such as a bond's coupon details or maturity date. The plugin is named ICE Data Services, and its listing carries the tagline "Analyze U.S. fixed income trade and reference data".